GitHub team membership and Discord roles for Model Context Protocol (MCP) groups are both driven from one place. That same place is where the member lists of MCP working groups and interest groups live, so it is where to look to see who is listed in a group. It is the project's access repository, found at https://github.com/modelcontextprotocol/access.